With peak booking season three weeks away, the developer of a wedding-planning app sees the word "legacy" beside the app's model, Claude Fable 5.1. She starts drafting an emergency swap, fearing that seating-chart suggestions will go dark mid-season.

No emergency is needed. Claude Fable 5.1 has the status "Active (legacy)": it is still available, though it is no longer the current Fable model. It was released on September 1, 2026, and its retirement will come no sooner than September 1, 2027. That date is the earliest possible retirement, not a scheduled shutdown.

The app can keep calling `claude-fable-5-1` on the Claude API through the rush. Anthropic does advise considering a migration to Claude Fable 5.2, the current Fable model, and the developer can plan that move for a quieter month.